The Chamelio connector, which links Claude to Chamelio's platform for in-house legal teams, includes these tools for documents and search:

```
search_documents
global_search
get_document
get_signed_documents
download_file
list_document_types
list_org_fields
```

All seven are named in the tool list on Chamelio's Claude marketplace listing, and each runs as the signed-in Chamelio user.